An organization running production on EKS, a staging cluster, and GitHub Actions has two kinds of boundary to model when setting up Workload Identity Federation for the Claude API. Differences between teams, namespaces, or permission levels are expressed as multiple federation rules under the same identity provider registration. The environments themselves usually get a registration each, three in this case, and that per-environment resource is the federation issuer.